**The orders service is allowed, so the key works there**

An agent needs your orders service, so you allow that host and restrict the environment's other hosts. Nothing in that host restriction stops the agent from using its credential on the orders service itself. Approvals for risky actions and narrower key permissions at the issuing service address that use. The case shows a general rule of Claude Managed Agents (beta): its limits do not replace each other.